**Vendor questions and NDA requests compared: escalation in Anthropic's legal-response skill**

Two commercial inquiry types handled by the legal-response skill in Anthropic's Legal Productivity Plugin are legal questions from vendors and NDA (non-disclosure agreement) requests from business teams. The skill drafts replies from templates, but it lists escalation triggers, meaning conditions under which Claude is told not to use a templated reply. The lists for these two types look at different things.

| Vendor questions | NDA requests |
|---|---|
| A dispute or potential breach is involved | The counterparty is a competitor |
| The vendor threatens litigation or termination | Government classified information is involved |
| The question concerns regulatory compliance, not just contract terms | The business context suggests a potential M&A transaction |
| The reply could create a binding commitment or waiver | The subject matter is unusual, such as AI training data or biometric data |
| The reply could affect an ongoing negotiation | |

The vendor list concentrates on conflict, regulation and the effect of the reply itself. The NDA list concentrates on who the counterparty is and what the agreement covers.

Both types are also subject to the skill's eight universal triggers, which apply to all categories:

- potential litigation or a regulatory investigation
- an inquiry coming from a regulator, government agency or law enforcement
- a response that could create a binding legal commitment or waiver
- potential criminal liability
- media attention, present or likely
- an unprecedented situation that the team has not handled before
- several jurisdictions with conflicting requirements
- involvement of executive leadership or board members

The binding commitment or waiver condition therefore appears twice for vendor questions, once in the universal list and once in the vendor list.